**Q: First week running the Claude review crew in CI. Should I let it start offering fixes right away, or hold off?**

Hold off. The README of the pr-review-crew quickstart (anthropics/claude-quickstarts), whose crew of Claude agents finds, proves and fixes bugs in pull requests, advises: "Start in observe mode and read every comment before you turn on its fixes." The demo's sample comment shows what observe mode looks like, with the line "Observe mode: this is what the crew would ask for, and it asked no one." Before the first CI run, also read `ci/README.md` in the quickstart folder, which says what your repository must set for the `ci/review.yml` workflow.